**Which ID to send when a contract ends**

When a contractor's subscription to a construction bid estimator lapses, the back end should stop charging Claude usage to that contractor without anyone opening the Console. The estimator uses Linked billing in Claude Platform OAuth, which is in beta.

The back end sends a revocation request to `https://auth.claude.com/v1/oauth/revoke` with the app's client authentication and one of two identifiers:

- `connection_id` (`ocon_…`) ends a single connection, the record that ties the customer's Claude organization to a user profile. Use it whenever you have it.
- `user_profile_id` (`uprof_…`) goes in place of `connection_id` and ends all of your app's connections on that profile. This covers a connection that the customer made after you saved your IDs.

For a contractor whose `connection_id` is on file, the estimator sends that. If the contractor may have connected again later, `user_profile_id` reaches that connection too.